Thomson Reuters CTO Joel Hron explained his company's quality bar in Anthropic's case study on its use of Claude: "The risk of providing wrong advice is substantial, so our quality thresholds are extraordinarily high." He went on to call the partnership with Anthropic exceptional, saying Anthropic's guidance and support had helped Thomson Reuters' engineering teams maximize the models.